**Q: So `recordsAddedToSep` in the Common Room plugin only counts sends that went through, correct?**

No. According to the manager-report skill in the Common Room plugin, `recordsAddedToSep` counts the contacts sent to each destination whether the send succeeded or not, so a failed send still adds to the number. A destination is a place a contact gets sent, such as an Outreach sequence or a Salesforce export. When `recordsAddedToSep` is queried as a metric, its grouping must include `sepDestination`. Because the failed attempts are in the total, the skill has Claude say what the metric counts when it matters, with wording like "sends count attempts, successful or not".